Writing a JSON Schema for a tool does not mean that the Claude TypeScript SDK enforces it. With one of the SDK's tool helpers, the beta tool runner (`client.beta.messages.toolRunner`) hands Claude's input to `run` with no runtime validation, so checks for absent or wrongly typed fields belong at the top of that function. The helper with this behavior is `betaTool()`.

```typescript
// run function for a JSON Schema tool made with betaTool()
const run = async (input: { sku?: unknown }) => {
  if (typeof input.sku !== "string") return "Invalid input: sku is required";
  return `12 units of ${input.sku}`;
};
```